**Comparison: `zoom-meeting-sdk` and `zoom-video-sdk` in the Zoom Plugin's Routing**

Two of the specialized skills in the partner-built Zoom plugin for Claude have similar names but receive different requests. The plugin lives in the anthropics/knowledge-work-plugins GitHub repository, and its reference file "Interview Answer: Routing with zoom-general" separates the two as follows.

| Request type | Destination skill |
|---|---|
| Embedded meetings | `zoom-meeting-sdk` |
| Custom video experiences | `zoom-video-sdk` |

The choice between them is made upstream. The reference assigns `zoom-general` the role of triage layer, the skill that examines a query first, and it leaves implementation to whichever specialized skills the query is routed to.

Some requests settle the matter on their own. A developer who asks to embed a Zoom meeting is routed to `zoom-meeting-sdk`, while one who asks to build a custom video experience is routed to `zoom-video-sdk`.

Other requests are less clear. Consider a developer who says only, "I want Zoom video in my app." That wording could describe either row of the table. For ambiguous queries, the reference directs Claude to ask one disambiguation question, and to ask it before locking the chain of skills. Here the question might be whether the developer wants an embedded meeting or a custom video experience.

Anyone who needs the canonical guidance on routing, or the structure for handoffs, is pointed by the same reference to the Query Routing Playbook (`query-routing-playbook.md`).